A finance team that wants an agent for fund accounting, know-your-customer (KYC) screening, credit memos, or pitch books can begin from a template that Anthropic provides. Teams using Claude Managed Agents get them as a cookbook, and teams working in Claude or Claude Code get them as plugins. Anthropic calls these its agent templates and offers them to financial services firms.